**Q: Who decides how long Claude Mythos 5 reasons before answering, me or the model? And do I have to enable anything?**

The model decides, and you steer. Claude Mythos 5 uses adaptive thinking, in which the model itself chooses how much to think, and on this model it is always on, so there is nothing to switch on. Your influence comes through the effort parameter. If you leave effort unset on the Claude API, Claude Mythos 5 runs at its default of `high`.

Older tutorials may show you setting `budget_tokens` by hand. That is extended thinking, the manual mode found on earlier models, and it is a different mechanism from the adaptive thinking that Claude Mythos 5 uses.